# Questions about M5Stack boards that seem broken after m5-onboard

These answers follow the m5-onboard skill in Anthropic's cwc-makers plugin, which installs UIFlow 2.0 and a MicroPython app bundle on M5Stack ESP32 devices.

**The cable came out during FLASH. Is the board lost?**
Usually not, though the skill warns against unplugging, especially on native USB, since it leaves the internal flash inconsistent. The mask ROM lives in silicon and outlasts a corrupted flash provided the USB PHY is intact. BtnG0 alone, or the full BtnG0+BtnRST sequence, usually reaches it, so there is no need to open the case. Running `m5-onboard go` again is the recovery: it is idempotent, and repeats download mode, the flash and the app push.

**Why does the device boot-loop after an NVS write?**
One documented cause is `set_blob`. NVS keys such as `boot_option` must be written with `set_str`, because UIFlow's startup calls `nvs.get_str()` and ESP-IDF tags strings and blobs separately. A blob-tagged key answers with `ESP_ERR_NVS_NOT_FOUND`. Call `nvs.erase_key(name)` and then `set_str`.

**The console repeats heap-debug output at the pairing screen. Has it hung?**
No. Those are asyncio diagnostics that UIFlow 2.0 prints while waiting there.

**Why can't iOS or the desktop Claude Buddy app see a Cardputer-Adv?**
Both filter out devices whose BLE advertisements have empty AD fields. That happens under UIFlow's default `boot_option=1`, whose background Flow-pairing advertisement wedges the NimBLE controller. Any later `gap_advertise(adv_data=...)` call raises OSError(-519) "Memory Capacity Exceeded", whatever the payload's shape. BLE peripherals on this ESP32-S3 board need `boot_option=2` along with a custom `main.py`.